**One developer never gets the company configuration**

Olu administers Claude Code for an insurance software team on Claude for Enterprise. Everyone receives the central rules except one developer, whose key comes from a small script at startup.

Server-managed settings reach a client only with a connection to `api.anthropic.com` and one of these credentials:

* a Team or Enterprise OAuth login
* an OAuth token in `CLAUDE_CODE_OAUTH_TOKEN`
* a directly configured API key
* a `user_oauth` Anthropic profile, on Claude Code v2.1.257 or later, provided the profile doesn't set a `base_url` other than the Anthropic API

Keys returned by an `apiKeyHelper` script don't trigger the settings fetch, and neither do Workload Identity Federation credentials. The developer's script is an `apiKeyHelper`, which explains the gap. Switching to an Enterprise login with `/login` makes the session eligible.